**Q: I figured every Claude SDK ships the tool runner. How do I create one in Rust?**

You can't, since the Rust SDK doesn't include a tool runner. That beta helper, which runs tools when Claude calls them and manages the request/response cycle and conversation state, is available in the Python, TypeScript, C#, Go, Java, PHP and Ruby SDKs. Rust code handles tool use with the manual loop. In practice your program does the runner's job: it checks each response for a tool request, executes the tool, sends the result back to Claude, and repeats until Claude returns a message without a tool use.